A trip-itinerary app lets users choose a model from a dropdown at any point in a chat. A tester plans half a route on Claude Fable 5.2, flips the dropdown to Claude Fable 5.1, and continues. The request succeeds and the logs are clean, so the developer marks the switch as safe.

A successful response doesn't prove that the reasoning came along. Preserved thinking, the carrying of a conversation's earlier thinking blocks into later turns, does not survive every model change. Some switches to or from Claude Fable 5.2 or Claude Mythos 5.2 drop the conversation's reasoning and raise no error. Going back to Claude Fable 5.1 is one of them, as Claude Fable 5.1 can't read Claude Fable 5.2's thinking blocks.

Before allowing a mid-conversation move involving either 5.2 model, the developer should check which switches keep the reasoning, pair by pair.